**Sales order and estimate tools in the Zoho Books plugin**

The Zoho Books plugin, found in the Claude marketplace, includes three sales order tools and two estimate tools.

```
create_sales_order
list_sales_orders
delete_sales_order
update_estimate
delete_estimate
```

The first three names concern sales orders, and the last two concern estimates. The plugin connects MCP (Model Context Protocol) to Zoho Books for automated billing and finance workflows, and its listing says to use plugins only from developers you trust.